**Adding one fact instead of repeating it**

Copy editor Nadia keeps reminding Claude that her publisher uses British spelling, retyping the same line in chat after chat. She wants that single detail stored.

Claude's memory accepts specific additions, and in the new memory experience there are two ways to make one:

- **In Settings:** go to **Settings > Your Claude** and select "Manage" next to **Your memory**, or go to **Settings > Memory** in the older Settings layout. Enter the information in the "Tell Claude what to change or remove" box.
- **In chat:** ask Claude to add the information to its memory.

The same two routes fill gaps after a memory import from another AI provider. The new memory experience is available on all plans, though a small number of Team and Enterprise organizations still use the legacy experience.